Where a Claude Cowork or Claude Code session lives decides whether it can be imported when an organization leaves Claude Enterprise. Cloud sessions can't be, so users finish or download that work before the cutoff date (their last day of access to work in claude.ai). Sessions on the computer are copied rather than moved, reaching as far back as the user selects. That copy happens in the Cowork & Code step of the import wizard in Claude Desktop on 3P (Claude Desktop on a third-party provider), a step that is unavailable when import is restricted to specific organizations.